**Blocking extensions installed from a folder**

The office manager who handles IT for a small architecture studio finds that staff have been loading home-built extensions into Claude Desktop straight from folders on their drives. So far her only control is a note in the team chat asking people to stop.

The setting for this is `developerModeEnabled`. Claude Desktop v2.37337.1 (2026-10-13) added it to let admins turn off Developer Mode and block installing extensions from a folder. It arrived among the changes for third-party (3P) deployments, and it also applies on standard deployments, so the studio can use it with either kind.

She uses `developerModeEnabled` to turn Developer Mode off on the studio's computers, which need v2.37337.1 or later because earlier versions predate the key.